**Am I right that changing an existing role in Zoom Contact Center is a PATCH on that role's own URL?**

That's correct. `PATCH /contact_center/roles/{roleId}` updates a role, and its operation ID is `updateRole`. The same path accepts GET to read the role (`getRole`) and DELETE to remove it (`deleteRole`).

The collection path `/contact_center/roles` handles two more basic operations: GET lists roles (`listRoles`) and POST creates one (`createRole`). According to the Contact Center reference in the partner-built Zoom plugin (`anthropics/knowledge-work-plugins`), the Roles tag has 10 operations in total. The five beyond these cover duplicating a role, deleting role privileges, and listing, assigning and unassigning a role's users.